A fact-checking dashboard for podcast editors shows each lookup the assistant made as a card, with the query on top and the findings underneath. The developer currently pairs them by timing, attaching whatever arrives next to the most recent card, and wants something sturdier.

Streamed Messages API responses that use the web search tool already carry a link. The call is a `server_tool_use` block with an `id`. The findings come in a separate block of type `web_search_tool_result`, and its `tool_use_id` holds that same value. In a `claude-opus-5-6` stream, both read `srvtoolu_014hJH82Qum7Td6UV8gDXThB`. Keying the cards on that identifier is enough. In Python, where `data` is a parsed `content_block_start` event:

```python
block = data["content_block"]
if block["type"] == "server_tool_use":
    cards[block["id"]] = {"results": []}
elif block["type"] == "web_search_tool_result":
    cards[block["tool_use_id"]]["results"] = block["content"]
```